**Letting parallel Claude Code agents edit separate copies of the files**

Several agents working on one repository at the same time may each need a copy of the files to edit. Claude Code provides that through worktree isolation. Claude runs in a separate git worktree, so its edits land in a different directory and on a different branch. For example, two subagents configured with `isolation: worktree` can run in parallel while each one modifies only its own copy.